**Q: As far as I can tell, a Claude Code mod has no way to notice when the prompt text changes without typing, like when someone recalls an old prompt or hits undo. Am I right?**

A: Not since Claude Code 2.1.300. That release added a mod hook named `prompt.change`, which is raised when the text in the prompt box changes without a typed edit. The changelog lists four causes: a recalled history entry, a clear, an undo, or a plugin's fill. Both of your examples are on that list, so a mod with a `prompt.change` hook is notified when a history entry is recalled and when the user undoes an edit.